An engineer customizing her plan's review workflow asks why a bad code caught early must be remembered after the reviewer has seen the error and chosen to move on.

The Prior Authorization Review skill in Anthropic's anthropics/healthcare repository answers with an implementation note in its Intake & Assessment subskill: "Store validation failure status. Step 5 will check code validity per rubric.md decision rules." When an ICD-10 diagnosis code or a CPT/HCPCS procedure code is invalid, the skill tells Claude to keep that failure status. Validation happens earlier in the flow, while Step 5, the Medical Necessity Assessment, calculates the recommendation by reading rubric.md, the file that holds the decision rules. Those rules give invalid codes an automatic PENDING status, so Step 5 needs the stored result to apply them. Her customization should leave that stored status intact.